An investigator running both a drug trial and an implant trial asks when her site can stop tracking participants' health problems in each. According to the Step 4 guidance of Anthropic's clinical trial protocol skill, adverse event (AE) collection for drugs ends 30 days after the last dose. Devices may need longer, depending on device type and the potential for late effects, so the protocol specifies 90 days, 6 months, or through the final visit. Long-acting agents and biologics may also extend the period. The 30-day mark is not absolute even for drugs. Serious adverse events related to the intervention continue to be collected beyond it, and if a participant contacts the site after the 30-day follow-up with an event potentially related to the intervention, the site reports it as an AE.